**IAM user and root user caller types for Amazon Bedrock (Anthropic PHP SDK)**

IAM user and root user are two caller types for Amazon Bedrock that the Anthropic PHP SDK added as an API feature in version 1.22.0. That version was released on 2026-12-16. A caller type describes which kind of identity made a call, and these two were added specifically for Amazon Bedrock.